Two unanswered requests hang on a helper agent in a charity-auction app: one to approve an email blast, one to look up a donor through the app's custom tool. The organizer cancels the helper, and the developer wonders what becomes of the two requests.

In a Claude Managed Agents multiagent session (beta), the helper is a child thread blocked on `requires_action`, the state of waiting for the client to confirm a tool call or supply a custom tool result. A `user.interrupt` carrying that thread's `session_thread_id` closes each pending call with an error tool result:

```
"Tool execution was interrupted before completion. Please retry."
```

Both the email call and the donor lookup get this result, so the app can clear both prompts from its screen.

A thread that belongs to a dynamic workflow run isn't covered by this behavior; the interrupt rules for open runs apply to it instead.